Suppose a Claude Enterprise admin restricts the Opus version that Claude Code would normally pick, and leaves other Opus versions permitted. A member asking for `opus` then gets the newest of those permitted versions. With all Opus versions restricted, typing `/model opus` fails, whereas setting `opus` through the `model` setting, `ANTHROPIC_MODEL`, or `--model` opens the session on a model that is allowed. This is how model family aliases behave under organization model restrictions in Claude Code v2.1.187 and later.